**Post-Incident Review: A Retry Loop That Kept Creating Agents**

*What happened.* A setup script used the `ant` CLI for the Claude API to create an agent, a resource in beta, and repeated the command on any nonzero exit code:

```bash
until AGENT_ID=$(ant beta:agents create \
  --name "My Agent" \
  --model '{id: claude-opus-5-6}' \
  --transform agent_id --raw-output); do
  sleep 5
done
```

The loop never finished, and every pass created another agent.

*First theory, rejected.* The team suspected a missing beta header. Commands under the `beta:` prefix attach the correct `anthropic-beta` header for their resource with no help from the caller. The `--beta <header>` flag serves only to override that default, such as when opting into a different schema version, so it had no role here.

*Cause.* `--transform` takes a GJSON path that filters or reshapes the response before printing. The path `agent_id` matched nothing, because the field is named `id`. A miss against a response body makes `ant` write an error and the body to stderr, leave stdout empty and exit with code 1. That failure comes after the request has gone out, so a create or update command has already done its work.

*Why testing missed it.* The author had tried the path on `ant beta:agents list`. Against list or stream items, a miss prints the whole item and the command does not fail. A list run with `--format raw` would have failed like the create command.

*Fix.* The loop was removed and the path became `--transform id`. The `--raw-output` flag stayed, since it strips the quotes from the string, like `jq -r`.